**What "invalid audience" means when publishing to the MCP Registry**

The error "invalid audience" tells you that your `mcp-publisher` binary is too old for the MCP Registry deployment it is working with. `mcp-publisher` is the command-line tool that a GitHub Actions workflow downloads in order to authenticate to the registry and publish an MCP server. The example workflow pins the tool to one release through an environment variable, and that value shows which binary produced the error:

```yaml
env:
  MCP_PUBLISHER_VERSION: v1.8.1
```

Breaking changes may occur while the MCP Registry remains in preview.